**I'm on the Free plan and mostly use Claude on my Android phone. I assume the quiz and translation cards are a paid-only thing?**

They aren't limited to paid plans. According to Anthropic's claude.com changelog, quiz, translation, and link cards in the Claude iPhone and Android apps are generally available on Free, Pro, Max, and Team plans. A Free account on Android is therefore covered. The condition to check is the app version, since availability applies to the latest version of the app. The changelog entry, titled "Quiz, translation, and link cards on mobile," also described the cards as rolling out, and on Team plans an admin can turn them off.